A backend developer at a bike-sharing company has inherited a ClickHouse Cloud setup from a teammate who moved to another project. The handover note mentions several pipes configured in the account but says nothing about their settings, and he wants to see how each is set up before he touches anything. In ClickHouse Cloud these are called ClickPipes, and the ClickHouse connector for Claude lets users inspect ClickPipe configurations through natural conversation. Two of the connector's tools concern them: `list_clickpipes` and `get_clickpipe`. After adding the connector from the Claude marketplace, he can ask Claude to list the ClickPipes and then ask about a particular one to look at its configuration.